Subagent delegation by Claude Fable 5.2 varies with the harness and the tasks. In Anthropic's testing, short tasks with a minimal subagent tool rarely led it to start a subagent, which is another agent that takes on delegated work. An agentic coding product whose prompts invite delegation saw it delegate readily. At higher effort levels such as `xhigh` and `max`, it also had subagents review its own work in an agentic coding product. Claude Fable 5.1 did not do that on the same tasks.